The developer of an event-ticketing assistant is writing a TypeScript script that registers a company Amazon S3 bucket with Anthropic and then links it to a workspace. He set no headers for registration and assumes that the linking call needs none either.

The two kinds of request differ. For customer-owned storage in Enterprise Frontier Safeguards (EFS, in beta), the TypeScript SDK sends the credential and the `anthropic-version` header automatically. On requests for External Storage, which is Anthropic's record of the bucket, it also adds `anthropic-beta: efs-2026-10-01`.

Workspace requests that set `inference_data_privacy`, such as attach and detach, don't get the beta header automatically. On those he passes `efs-2026-10-01` to the SDK himself. The Python and C# SDKs work the same way. So does the `ant` CLI, where the value is given as `--beta efs-2026-10-01` on those workspace commands.